**Questions and answers: how analysts and Claude share work in Bridgewater's Investment Analyst Assistant**

The Investment Analyst Assistant was a tool that asset management firm Bridgewater Associates was building with Claude on Amazon Bedrock in September 2023. The answers below reflect statements made then by Anthropic and by Aaron Linsky, CTO - AI/ML at Bridgewater Associates, neither of whom named a Claude model version.

*Why does code matter to Bridgewater's analysts?*
Anthropic explained that the firm looks for the cause-and-effect linkages driving global markets. Revealing them takes significant analyst time spent understanding and systematically stress testing hypotheses, and that work is often done in code. Analysts create charts and tables to test hypotheses, synthesize their findings and share their research.

*What was Claude expected to change?*
Bridgewater's team was working with Claude on Amazon Bedrock to make that process more efficient and scalable.

*Does every code change have to go through Claude?*
No. Linsky said the assistant enables "the editing of code in place", so an analyst decides whether to use Claude or to make a simple change directly.

*What happens after an analyst edits the code?*
The assistant can iterate on the updated codebase. Linsky said in-place editing enables quicker loops, and that many other chat-style assistants do not offer this.

*What if the assistant is unsure how to proceed?*
Linsky said that when it isn't certain about the path to take, it asks clarifying questions before attempting to execute.